A data loss prevention startup is drafting the supported-sources table for its new Claude connector, and the engineer must decide what each row can promise. Prospects mention browser conversations, uploaded spreadsheets, shared projects and coding sessions.

The Compliance API has endpoints that retrieve and delete claude.ai chat content, file uploads, projects and project attachments. They support three kinds of work: eDiscovery (electronic discovery) exports, data loss prevention (DLP) enforcement, and account-deletion responses. These endpoints are available only to Claude Enterprise organizations, so the table needs that condition beside those rows.

Coding sessions need a separate row. Transcripts of sessions in apps such as Cowork and Claude Code are covered by session transcript retrieval, not by the chat, file and project endpoints. For the claude.ai rows, the customer supplies a Compliance Access Key with `read:compliance_user_data`, plus `delete:compliance_user_data` if the connector deletes content.